Lena is a finance auditor at a construction group. To review how the company's Claude Enterprise billing is configured, she books a screen share with an Owner and asks him to click through pages while she takes notes. She needs to look at everything and change nothing.

The "Can view" level of a custom role's admin permissions covers this. It gives read-only access: the member sees the same pages and settings as someone who can manage that area, but every control is disabled or shown as read-only. It suits compliance reviewers, finance auditors, security teams and anyone else who has to see configuration without altering it.

The Owner opens Organization settings > Roles, creates or opens a role for her group, selects the Permissions tab and sets Billing to "Can view." The grant spans the entire area and can't be narrowed to single pages.